**What a small multi-agent fact-check cost**

For $0.60 and 1.3 minutes, subagents extracted, verified, skeptic-checked and reported on 10 claims against four source files. The log showed about 50 agent tool calls and nearly 200,000 tokens, coordinated by a JavaScript script 79 lines long. These figures describe a single run, and a stage that fails and is relaunched raises the cost. They came from the sample output of the Claude Cookbook example published July 22, 2026, which ran a Claude Code dynamic workflow through the Python Agent SDK.